Late on a Friday, an engineer at a music licensing service starts the application that will let record labels have retained Claude prompts and responses kept in customer-controlled storage on Amazon Bedrock. Her plan is to paste the follow-up URL into a public team channel and let someone finish on Monday.

Both halves of that plan break the rules for an Enterprise Frontier Safeguards (EFS) platform application. The response to `aws bedrock start-trusted-access-program-account-application` carries an `applicationToken`, which completes this link to the Verification Portal:

```text
https://portal.anthropic.com/partner-login/aws#applicationToken=<application token>
```

The link has to be opened within an hour, so Monday is too late, and it is to be treated as a secret, so it doesn't belong in a widely read channel. She should start the application at a time when the person signing in to the Anthropic organization is ready.